Jonas runs operations for a small publishing firm. His team reaches Claude through its Google Cloud project, a nightly summarizing job keeps hitting rate limits, and the charges arrive on the Google Cloud bill. He can't tell which company to write to.

The team uses Claude Models on Google Cloud (Anthropic managed), where Anthropic operates the Claude API while Google Cloud handles access and Google Cloud Marketplace handles billing. For rate limits on this service, the contact is Anthropic Support.

The same team covers Claude itself, including models and API errors. An example is an HTTP 404 `not_found_error` that remains after the model ID has been checked. An HTTP 403 permission error is different: it comes from Google Cloud, and Jonas can investigate it himself by checking the project's enabled services and the account's roles.